**Q: Quick sanity check on Claude Mythos 5 limits: if the context is a million tokens, can a single reply be that long too? And can it draw a diagram as an image?**

No on both counts. Claude Mythos 5 has a context window of 1M tokens, but its maximum output is a separate, smaller number: 128K tokens, which is the limit on the synchronous Messages API. As for formats, the model accepts text and images as input and returns text as output. You can send it a picture of a network diagram along with a question and get a written answer back, but the response won't be an image. Use of Claude Mythos 5 is limited to organizations verified through Anthropic's verification programs.